**Review notes on a pull request titled "Faster support bot: p90 now under 10 s"**

The application calls the Claude API, and the pull request turns on fast mode.

**The percentile claim.** The goal was "p90 under 10 s", so the percentile to report is p90 and the metric is the one the goal refers to. The description does not say how many tasks were timed. Please confirm that the data holds enough tasks to show a p90 before stating that the target is met.

**Existing features.** The description says the bot "already streams and caches". Please show this from the code or logs, for instance with cache reads greater than zero. If caching is not actually working, that should be understood before further levers are added.

**The choice of lever.** Fast mode is paid. Cutting output tokens works on the same part of task time, output tokens ÷ output speed, without adding cost. It should be considered alongside fast mode.

**Quality.** This repository has no eval, so the change cannot be called a win. Please retitle it, describe the timing as a direction, and put "quality not checked" in the description and the commit message. Any seconds that were estimated and not measured should come out.

**Next step.** `/claude-api build-eval` will create the missing eval, which is what confirms that a latency change kept quality. If that has to wait, attach the old and new replies side by side for a sample of real inputs, so that reviewers have an inexpensive check to read. Drafting an alternative diff does not depend on the eval and can start now.